**Planning a conference schedule on a quick model**

An event-scheduling agent arranges talks, rooms and speakers. The developer picked a faster model for the many small steps, but the overall plan is sometimes weak. His workaround is to stop the run, send the state to a stronger model, and paste its advice back in.

The advisor tool on Claude Platform builds that consultation in. It involves two roles. The executor is the faster model that does the work. The advisor is a more capable model that the executor can consult. The consultation happens mid-generation, while the executor is producing its response, and it yields a plan or a course correction.

In the scheduling agent, the executor can ask the advisor for a plan before placing sessions, or for a correction when room conflicts start to pile up, and then continue with the task.